Keiko teaches pottery classes and takes bookings through PayPal. Months ago she switched on a setting that copies those payments into her accounting software automatically. At month end she wants her income matched up without any class fee being counted twice.

The month-end-prep skill in Anthropic's small-business plugin carries a warning for this setup. If the user has the PayPal-QuickBooks auto-sync enabled, PayPal transactions will already appear in the QuickBooks register, the month's line-item list of transactions. They must not be double-counted during reconciliation, which is Step 3 of the skill. Before matching, the skill tells Claude to check whether the QuickBooks deposit lines have "PayPal" in the account or memo. For Keiko, a $90 deposit with "PayPal" in its memo points to a fee that has already synced, so it should be counted once.